**Q: Every bank template I've used is laid out differently. What does Claude look at before entering anything when it follows the 3-statement-model skill?**

Because templates vary in tab naming and organization, the 3-statement-model skill in Anthropic's anthropics/financial-services repository has Claude review all tabs first. Its template review checklist has four items:

- Identify which tabs exist, since not all templates include every schedule.
- Note template-specific tabs that fall outside the skill's list of common names.
- Understand tab dependencies, such as which schedules feed the main statements.
- Locate input cells versus formula cells on each tab.

Once the template is mapped, Claude is to show the user the tabs and sections it identified and confirm before touching any cells.